# Incident write-up: a files-only server that kept the Inference hooks breaker tripped

**Background.** A Claude Enterprise organization used Inference hooks, which hold checked content until an AI security server of the organization's choosing returns allow or deny, and only then let Claude process it. Prompts and tool calls are the default coverage. This team cared about uploads, so it turned on file checks, the beta capability that extends Inference hooks to uploaded files, and wrote a server that handled files and returned an error for anything else.

**What happened.** A bad deployment took the server down long enough to trip the circuit breaker. Anthropic stopped contacting the server for enforcement, and the organization's **Failure handling** choice, **Block the request**, applied to every inspected request. Engineers restored the server and changed no Inference hooks settings, expecting the breaker to reset by itself. It stayed tripped.

**Cause.** Automatic recovery begins 3 minutes after a trip. At most about once per minute, Anthropic sends a background test request, and a valid verdict of either kind resets the breaker. That test request is a prompt. The files-only server answered each one with an error, so recovery never succeeded.

**Resolution.** An Owner turned **Enforce verdicts** back on, which reset the breaker. The team then changed the server to return a valid verdict for prompt requests too.

**Finding.** The developers had implemented the request schema, the verdict schema and signature verification correctly. They had skipped the feature's operational semantics, meaning how it behaves around failures and recovery, which a developer of an AI security server has to account for as well. They also noted that changing any Inference hooks setting after a trip stops automatic recovery altogether.